**An image or document URL that cannot be fetched**

A failed download does not halt a Claude Managed Agents session (beta, Claude API). If an image or document is supplied by URL and that URL cannot be downloaded, the agent proceeds without the content block. The session records a `session.error` event, and its `retry_status`, the field that says what the client should do next, is `retrying` in every such case. The error type to match on is `media_download_failed_error`.